**What's Qodo's PR review tool, and at what scale does it run?**

The product is Qodo Merge, Qodo's Claude-powered pull request reviewer. It provides instant reviews at pull request time, a stage where delays often bottleneck releases. Anthropic's customer story on Qodo reported that Qodo Merge processed approximately 1 million pull requests per quarter across enterprise customers, and said its reviews catch issues that humans miss. Within Qodo's lineup, Qodo Merge follows planning and code generation, which the story assigns to Qodo Gen (an IDE extension) or Qodo Command (a CLI agent).